**Q: My understanding is that being HIPAA-ready blocks memory from being copied in the Claude Desktop migration to Claude Enterprise. Correct?**

That's a mistaken assumption. Anthropic turns on the migration of memory separately for each organization, and where it has done so for a HIPAA-ready organization, Claude still copies the user's memory and project memory into Claude Enterprise on the same computer. Tasks in Claude Enterprise there can send the copied notes to Anthropic.

What HIPAA readiness does change is the later step: a project's memory doesn't go to the user's Claude account afterward, whether the user's memory setting is on or off. On Claude Desktop 20.24353.0 or later, Claude skips the copy on a computer whose Claude Code managed settings set `autoMemoryEnabled` to `false`.